**Does marking an async tool call failed cancel the job?**

*I set `status` to `"failed"` on a slow build call in the Claude Messages API, but the build kept running on our CI box. I thought failing the call would kill it.*

It won't. A `failed` result is information for Claude: it says the call has ended. It has no effect on the build itself. With async tools, your application is what runs the work, tracks the running calls, and sends results, while the API reads each call's state only from the conversation.

Ending a call early is therefore two jobs. Stop the build in your own code, and write the `failed` `tool_result` so Claude doesn't wait for an outcome that isn't coming.